Spending time with AI both at work and personally is the first thing asked of enterprise leaders new to the technology, according to advice given at Anthropic's "The Briefing: Enterprise Agents." For leaders who are not doing so, the message was that this "needs to change right now." The advice came from Epic's Seth Hain, who serves as SVP of R&D at the company behind the MyChart patient software.